One global "do not decrypt" list exists on the outbound gateway at a fitness-club franchise, and a helpful administrator offers to add whatever names the developer sends. The developer runs the components that let Claude call the class-roster tools and wants their long-lived connections to pass without decryption.

For a Claude Enterprise MCP tunnel behind a forward proxy that intercepts TLS, this is the option of exempting the tunnel client. Two hostnames are exempted from interception:

```
elm.relay.anthropic.com
maple.relay.anthropic.com
```

The global list is the wrong place for them. The exemption should apply only to the tunnel stack's egress addresses, meaning the addresses that its traffic leaves from. Scoped that way, inspection and Tenant Restrictions still cover the other machines, such as front-desk computers and staff laptops.